Custody of `ANTHROPIC_ENVIRONMENT_KEY` sits with the customer who runs a Claude Managed Agents self-hosted environment, and so does its rotation. This key is the Console-generated credential for one environment's work queue. Keep it in a secrets manager. Rotate it whenever it has been exposed, for instance after it shows up in a committed file or a log line. Anthropic cannot fast-revoke a leaked environment key, which makes rotation by the customer the response to an exposure.